**Do `agent.message` and `agent.custom_tool_use` events have the same fields? I'd like one handler for both in my Claude Managed Agents Python client.**

Their shapes differ, so branch on `event.type`. An `agent.message` event has a list of blocks in `event.content`, and what the agent said is in `block.text` on each block of type `"text"`. An `agent.custom_tool_use` event, a call to a tool that you defined, gives you `event.name`, `event.input` and `evaluated_permission`.

```python
import json

if event.type == "agent.message":
    for block in event.content:
        if block.type == "text":
            print(block.text, end="", flush=True)
elif event.type == "agent.custom_tool_use":
    print(event.name, json.dumps(event.input))
```

Receiving the custom tool event isn't enough reason to execute anything. Its `evaluated_permission` value decides whether your client runs the tool.